**When the last line doesn't say `end_turn`**

If your run ends with `Session idle:` followed by a stop reason other than `end_turn`, read the Claude Managed Agents documentation about how a thread goes idle after a stop. Such output is possible because the Python tutorial client for async tools (beta), which runs a custom tool in the background, never tests for `end_turn` specifically. It keeps reading only at `requires_action`, when a call still waits on you, and reports any other reason before exiting its loop. The check is `event.stop_reason.type != "requires_action"`, applied to each `session.status_idle` event.